**Which models can run at fast speed through the Messages API on the Claude API?**

Four models, with two different statuses. Fast mode, which runs the same model with faster inference when a request sets `speed: "fast"`, is offered in the Messages API on the Claude API as follows:

| Model | Status |
| --- | --- |
| Claude Fable 5.2 | Available |
| Claude Mythos 5.2 | Available |
| Claude Opus 5.5 | Available |
| Claude Opus 5 | Research preview |

For Claude Opus 5, access goes through your account manager, and requests need the `fast-mode-2026-02-01` beta header. These statuses describe the Claude API only. The Google Cloud platforms and Microsoft Foundry each have their own set of fast mode models.